Part 4 of the `cold-start-interview` skill in Anthropic's product-legal plugin (claude-for-legal repository) collects seed documents. Claude asks to read ten recent launch reviews, specifying counsel's own documents, where counsel said "here's what I'm worried about" or "this is fine, ship it," and not PRDs (product requirements documents). If Jira, Linear or Asana is connected, Claude is to query for tickets with legal review comments or a "legal review" status and pull the last 10-15. Otherwise the user points Claude at a folder or a few docs.